**Q: So, everyone on our team has set up their own cloud environment in Claude Code on the web, and I'd rather we all used the shared ones. Can I enforce that, or do I just have to ask nicely?**

It can be enforced. Claude Code 2.1.347 added a setting to Claude Code on the web that turns off personal cloud environments. With personal environments off, members can start new sessions only in environments that are shared with the organization.

The setting has two requirements. It is available on Team and Enterprise plans, and it is an Owner setting, so if you don't hold the Owner role, ask someone who does to change it.